**Our agent runs on Claude Sonnet 5.6 and I want to send hard turns to Claude Fable 5.2. Moving to a stronger model always preserves the thinking, doesn't it?**

Not for this pair. Claude Opus 5.6 is the only other model that reads Claude Sonnet 5.6's thinking blocks, so it's the only destination that keeps the reasoning. Sending the conversation to Claude Fable 5.2, or anywhere else, is a downgrade in preserved-thinking terms: the new model can't read the blocks, the API drops them for that request, and the request still succeeds.

Claude Opus 5.6 is more closed still. No other model reads its blocks, so every switch away from it loses its reasoning for that call. These rules for the two 5.6 models have not yet been observed directly.